Ingrid writes the dispatcher for an agent that tests a museum's ticketing site. Some of Claude's tool calls arrive labelled as members of a family of related tools, and she is unsure whether her reply can carry that label too.

It can. In the Claude Messages API, a `tool_use` block for a toolset member has an optional `toolset_name` that names the toolset family the member belongs to. The `tool_result` block has an optional field of the same name, which gives the toolset family of the paired `tool_use`. Ingrid's dispatcher therefore takes the family name from the call that it is answering and sets it as `toolset_name` on the result, alongside the `tool_use_id`. The value is a string of 1 to 64 characters matching `^[a-zA-Z0-9_-]+$`, meaning letters, digits, underscores and hyphens only. The field may also be null.